**Content-based file organization in Claude Desktop**

A cluttered desktop usually holds scattered screenshots, project folders with cryptic names and downloads that were never moved. Claude, working in a task in the Claude Desktop app, can tidy such a desktop according to what the files contain. It reads through everything, sorts the items into a clean folder structure and reports what went where.

The work follows a visible sequence. Claude scans the desktop, assigns each file a category and creates folders to match. One cleanup might produce five of them: Screenshots, Photos, Videos, Documents and Projects. Progress updates appear while the task runs, and a summary of the changes arrives at the end. That summary includes a list headed "Cleaned up," which records removals such as empty junk files and empty folders.

Access is limited in two ways. Claude reaches only the folders that the user has connected, and it works within the permissions that the user has set. The desktop app is also the route to the files: a task that runs in the cloud reads and writes local files through Claude Desktop. For that reason the task has to be started from the desktop app, and the app has to remain open while Claude works.

The conversation stays useful after the sorting ends, because Claude remembers which items it moved and where it put them. A user who is hunting for a file in the new structure can continue the same conversation and ask, for example, "Where did that budget spreadsheet end up? I think it was called Q3_budget or something like that."